**Q: Two of my tools, `add_item` and `apply_discount`, both modify the same cart. Claude requested both in one turn. Fire them off together for speed?**

Probably not. The Claude API leaves the execution strategy for multiple `tool_use` blocks (tool requests in one response) to you, and the right choice depends on what the tools do. Three properties suggest that sequential execution might be better: side effects, shared state, and ordering requirements. Your cart tools change data and touch the same object, so running them one at a time in the order they appear is the sensible option. Concurrency is usually safe for independent, read-only operations, where it reduces latency. With either strategy, the next user message returns one `tool_result` per call, matched by `tool_use_id`.